To track competitors for marketing and pass the findings on to sales, monday.com split the work between two AI agents, as claude.com reported in August 2026. Monitoring competitors, detecting and categorizing signals, and issuing alerts and weekly briefings are assigned to the Competitive Intelligence Agent. When signals are approved, updating battlecards and notifying sales right away is the task of the Battlecard Agent.